The Getty Images MCP server lets a user search editorial and creative content from a Claude conversation. Its Claude marketplace listing says that it can query Getty Images' full library of photography, illustrations, and footage. A query can be made by keyword, event, date, or person, and the stated aim is to find imagery that matches real-world moments or brand-driven creative work.